**Starting in a subfolder: what a parent directory still supplies**

When Claude Code starts in a subfolder, a parent directory's hooks in `.claude/settings.json` do not load, and neither do the other keys in that file. For those, Claude Code looks only at the `.claude/` folder of the current working directory, plus `~/.claude/settings.json` and managed settings. One kind of configuration does get a search through the current directory and its parents, along with `~/.claude/` and managed settings. That kind is output styles.